The Developer API key, a secret made in the Claude Console so code can call Claude, is an optional route into the Claude API rather than a required one. Claude Platform also offers authentication methods that work without any key. It makes sense to review the available authentication paths first, and to create a Developer API key when the method you settle on calls for one.